**Getting the claude.ai copy of a plugin to load in a Claude Code terminal session**

You may see a plugin reported as not loaded in a terminal session while your own same-named copy, installed from a marketplace or passed with `--plugin-dir`, runs in its place. Disabling your copy is the way to let the other one load. The reason is rank: every other plugin origin in Claude Code's name-conflict order sits above a plugin synced from claude.ai.